A golf resort group plans to drop one machine from its Claude setup. The technician lists only what is running today and leaves out a copy that was switched off in autumn and a second copy on a shared server.

That inventory is too short. Removing one install of a Claude Enterprise MCP tunnel begins with finding out which installs share the departing one's certificate authority (CA). Print the CA fingerprint of every install of the tunnel and record it. Stopped installs count, and so do installs that share a cluster or host.

Aim the fingerprint command at one install at a time. On Helm, use that install's own name and cluster context. On Docker Compose, run it from that install's own deployment directory. The record later shows which CAs must stay, since a revoked CA breaks requests on any install still using it.